**Q: What does `ip-clause-review` actually take from the practice profile, and why does jurisdiction matter so much?**

Three things come from the practice profile, the CLAUDE.md file that the ip-legal plugin in anthropics/claude-for-legal keeps for a team. The first is the jurisdiction footprint. The second is who approves deviations and at what severity. The third is the work-product header to prepend to outputs.

According to the `ip-clause-review` skill, the jurisdiction footprint matters because it affects four questions: whether moral rights waivers are enforceable, whether work-for-hire applies, whether an implied assignment fills a gap, and how broad license grants can be.